Claude.ai is Anthropic's free web interface to Claude, and the company's article "Fix software bugs faster with Claude" (October 28, 2025) calls it ideal for three debugging jobs: quick error analysis, generating hypotheses about a bug's cause, and understanding stack traces. According to the article, it can be reached from any browser, desktop or mobile device and requires no setup. A developer might paste in a CI test failure and ask, "What could be causing it?"